**Worked example: planning a fair benchmark of Claude Sonnet 5 against Claude Sonnet 4.6**

A team wants to compare the two models through the Claude API. Its first plan leaves the effort parameter unset on both. Effort controls the trade between intelligence and token spend, and both models default to `high`, so the plan looks even.

The shared name hides a difference. As a rough mapping of intelligence:

| Claude Sonnet 5 | Comparable Claude Sonnet 4.6 level |
|---|---|
| `medium` | `high` |
| `high` | `max` |

Running both at `high` therefore sets Claude Sonnet 4.6 at `high` against a Claude Sonnet 5 configuration closer to the older model's `max`. The team revises the plan to pair runs by the thinking length it observes, not by the effort label.

The mapping also suggests a cost experiment. Production currently uses Claude Sonnet 4.6 at `high`, so Claude Sonnet 5 at `medium` is a candidate with roughly comparable intelligence. `medium` is the level intended for cost-sensitive cases that reduce token usage at some expense in intelligence. The team leaves `low` out of its complex test cases, since that level is reserved for short, scoped tasks and latency-sensitive work that is not intelligence-sensitive.

One more note goes into the plan about answer length. Claude Sonnet 5 has no fixed verbosity and sizes each response to the complexity of the task. The team should usually expect brief replies on the simple lookup items and longer ones on the open-ended analysis items.